Colleagues being connected, and the organization's GitHub Enterprise Server instance being configured, does not let a person add a marketplace from that instance in claude.ai user settings. That person's own GitHub Enterprise account must be connected to Claude, so it is the first thing to check on Team and Enterprise plans. The missing connection shows up as a generic error like "Marketplace couldn't be added". Elsewhere on claude.ai, the usual sign is "Repository not found. If it's private, GitHub access is required".